**Q: My mod isn't listed on the `mods active` line in `/plugin`, and none of its commands show up. How do I find out why Claude Code dropped it?**

Those two symptoms together mean the mod's hooks module didn't load. If Claude Code refused the module, the debug log (start with `claude --debug` to get one) contains a line beginning with `hooks module`, then the mod's name, then `not loaded:` and the reason. For a mod loaded with `--plugin-dir`, it looks like this:

```text
hooks module first-mod@inline not loaded: disableAllHooks in managed settings
```

The text after `not loaded:` identifies the refusal. When the log has no such line for your mod, check other causes of a load failure, such as a Claude Code version that is too old.